**Q: Did the older Opus models run out of output room on Terminal-Bench 3, and what did those tasks cost?**

Claude Opus 4.7 did in some cases: 11 of its 148 attempts ended at its output cap. Those attempts were part of Anthropic's Terminal-Bench 3 runs (benchmark version 3.0, 74 tasks, two runs per model) on Claude Managed Agents at `high` effort, August 27 to 28, 2026, with custom shell and file editor tools.

On cost, Claude Opus 4.7, Claude Opus 4.8, and Claude Opus 5 each spent $8 to $15 USD per task. The amounts are what a customer would be billed at list prices, re-priced request by request from the runs' usage records with the 5-minute prompt cache lifetime.